Before approving a new tool for her company's biologists, Priyanka, an R&D IT engineer, asks two questions. Can Claude change anything in the outside database it connects to? And will the scientists see the full range of data sources, or only a trimmed selection?

For the Open Targets connector for Claude, both questions have direct answers. The connector makes the Open Targets Platform GraphQL API accessible as read-only, so Claude can query the Platform's data through it but cannot write to it. On coverage, the connector includes all sources listed in the Open Targets Platform documentation. The Platform itself is a tool for systematically identifying and prioritizing potential therapeutic drug targets. If Priyanka wants further technical details of the integration, they are in Open Targets' MCP Server Documentation.